**Q: My connector's tool is set to "Always allow" and I'm in Auto mode, yet Claude still stopped to ask before uploading a file. Is that a bug?**

That's expected behavior. With file transfers through connectors, currently in beta, Claude asks for approval before it sends the first file to each connected app. The prompt appears even in Auto mode and even when the connector's tool is set to "Always allow." When it appears, check the file and the app before you approve.

After that first file, Claude may send files to the same app without asking, depending on your permission settings. A different app gets its own first-file prompt.